**Is a second user message in a row allowed?**

Yes. A request to the Claude Messages API may carry one user message directly after another, so there is no need to squeeze extra text into the message that holds `tool_result` blocks. This matters for agents using the advisor tool (beta, `advisor-tool-2026-03-01`) that want to remind the executor model to seek advice. Testing by Anthropic on Claude Haiku 4.5 and Sonnet executors showed equivalent behavior between a sibling block and a standalone message, and the standalone form keeps the reminder clearly set apart from tool output. The recommended placement for the mid-conversation nudge is therefore its own message, following the results.